Some legal questions cannot be answered from one contract alone, because they involve several agreements or ask how contracts compare. For these multi-contract questions and comparisons, Claude can delegate the work to an AI legal agent. That agent is the Chamelio agent, and Claude reaches it through the Chamelio connector on the Claude marketplace.